An analyst preparing a usage report fills every blank "sender" cell with the name of the session's owner, assuming that blank means the owner typed the message. With Anthropic's Compliance API, that shortcut is unsafe. In the Retrieve remote session messages response, `sent_by_user_id` is the identifier of the human account that sent a turn on an agent-owned session.

On user-owned sessions the field is often null, and a null there does not mean that the session's `user` sent the turn. A tool result illustrates the trap: in a session returned as the messages of the user's chat, it comes back as a `user` entry with `tool_result` blocks and `sent_by_user_id` null. She should use the identifier when it is present and mark other turns as unattributed, without copying in `session.user.id`.